**Q: Our designers already have mockups for a fully custom meeting screen in our Electron app. I figured we should build that first and wire up Zoom joining afterwards. Is that the recommended order?**

The recommended order is the reverse. The Meeting SDK Electron runbook in the partner-built Zoom plugin, published in Anthropic's knowledge-work-plugins repository, advises choosing the default/full UI first. A custom UI comes only after join/start is stable, meaning that the app reliably joins or starts meetings. For your team, that means embedding the Zoom Meeting SDK with the default interface, getting the join and start flow working there, and then moving to the designers' custom screen.